**Q: I assumed Claude project instructions were only for tone. Can they make Claude do a task automatically when I drop in a file?**

They go beyond tone. Project instructions in Claude can also automate workflows, and it helps to think of them as programming Claude's behavior for that project. A typical example:

```
When I upload a meeting transcript, create a structured summary using this template.
```

To set this up, click "Add" or "+" next to "Instructions," write the trigger and the action you want, and click "Save instructions." Because instructions apply to every chat in the project, you can upload a transcript in any conversation there without retyping the request for a summary.